The formatting standards of the Pitch Agent pitch-deck skill, in Anthropic's anthropics/financial-services GitHub repository, are meant to be adapted to the specific PowerPoint template in use. The adaptation covers four areas. For colors, the template's brand colors are used rather than prescribed ones. For fonts, the template's font family is used. Spacing matches the template's existing conventions, and layout follows the template's section structure.